Ngozi builds a tool for an architecture firm, written in PHP, that reaches Claude through Foundry. She now wants the tool to work with uploaded project documents and with packaged skills, but the Foundry client installed in her project, from an October 2026 release, has no support for either. She has started sketching hand-written HTTP calls to fill the gap.

A version bump makes that sketch unnecessary. The Anthropic PHP SDK added files and skills to its Foundry client in version 1.5.0, released on 2026-11-04. The Foundry client is the SDK's client for using Claude through Foundry, and releases before 1.5.0 did not include these two resources on it. Ngozi should update anthropics/anthropic-sdk-php to 1.5.0 or a later version and then use files and skills from the Foundry client she already has.